**Q: A teammate says we have to export signing keys from Entra ID and Cloud Run by hand before federating into the Claude API. Sounds painful. True?**

Usually not. Workload Identity Federation, which exchanges your provider's OIDC JWT for a short-lived Anthropic token, defaults to the `discovery` JWKS mode. There Anthropic finds the provider's public keys itself by reading its OIDC discovery document and following `jwks_uri`. Most managed providers support this, including Entra ID, Cloud Run, EKS, GKE and GitHub Actions.

The condition is that the provider serves a standard discovery document on the public internet. Supplying keys by hand is the separate `inline` mode, meant for cases such as air-gapped environments.